`aws_region="us-west-2"` gives the Python SDK's `AnthropicBedrock` client an AWS region on Amazon Bedrock (`bedrock-runtime`), and it can appear in a call to a global endpoint. The `global.` prefix on the model ID is what makes routing global.

```python
from anthropic import AnthropicBedrock

client = AnthropicBedrock(aws_region="us-west-2")

message = client.messages.create(
    model="global.anthropic.claude-opus-4-6-v1",
    max_tokens=256,
    messages=[{"role": "user", "content": "Hello, world"}],
)
```

Models numbered 4.6 or lower don't support API version `2026-10-21` on Bedrock, which the latest SDK sends by default, and such requests can return a 400 error. Install the earlier major version with `pip install -U "anthropic[bedrock]<2"`.